**The four modes of the Zoom Layers API**

The Zoom Apps SDK's Layers API has four modes, per the Zoom plugin's reference in anthropics/knowledge-work-plugins. Team pairs the `immersive` view with the `person` cutout, giving a canvas of background-removed participants for podcasts, talk shows or classrooms. Presentation pairs `immersive` with the `rectangle` cutout, showing full-width participant video tiles for presentations and branded meetings. Camera is an overlay on the user's own camera feed, rendered off-screen (OSR), for branding, name tags and effects. Controller is a sidebar app that coordinates the Layers modes, and the other three all require it.